**The `client requests are open` warning during a load test**

A Claude apps gateway replica logs `client requests are open` once open requests outnumber its limit on concurrent upstream requests. In production, requests begin waiting there. A provider-free load test still produces the warning but doesn't reproduce that wait, and it shows nothing about how fast the provider is, what limits it enforces, or the network path to it. Such a test does measure the gateway itself, its Postgres database, and whatever sits ahead of the gateway. These are the boundaries of `load_test_mode` in `gateway.yaml`, available from Claude Code v2.1.282 on the gateway server.